In Go, the choice to receive Claude's tool-loop responses as events is made when the runner is built. An outer range loop then gets a stream for each API call, an inner one gets the events, and errors are tested at each level. With the Claude Go SDK's beta tool runner, this means calling `client.Beta.Messages.NewToolRunnerStreaming` with a `[]anthropic.BetaTool` slice and `anthropic.BetaToolRunnerParams`, not `NewToolRunner`, and iterating `AllStreaming(ctx)`.

```go
for events, err := range runner.AllStreaming(ctx) {
	if err != nil {
		log.Fatal(err)
	}
	for event, err := range events {
		if err != nil {
			log.Fatal(err)
		}
		fmt.Println(event)
	}
}
```